**The computer use tool for work beyond webpages**

The computer use tool gives Claude control of a full desktop, working through screenshots and coordinates alone. It is the right choice once a task leaves the browser. The browser use tool (`browser_toolset_20260801`) fits tasks that stay inside webpages, where Claude can use page structure such as the accessibility tree, forms and tabs as well as screenshots.